Kwame, a consultant, is setting up automations for a new client. He would rather begin from something ready-made than from nothing, he needs to look up the structure of things as he works, and he expects to remove leftover test items when he finishes.

The tool list of the Celigo connector for Claude covers each stage by name. For starting out, it offers install_template. For looking things up, it has get_schema and get_skill. For cleanup, it has two deletion tools, delete_resource and delete_lookup_cache_data, the second named for removing lookup cache data. These five sit alongside the connector's other tools for Celigo's integrator.io platform. Kwame finds the Celigo connector in the Claude marketplace on claude.com and adds it with "Add to Claude".